# Troubleshooting: an edited system prompt has no effect (Claude Agent SDK for Python)

**Symptom.** You changed the custom system prompt, or the `append` text on the `claude_code` preset, but the change has no effect in a continuing or resumed session.

**Background.** The Claude Agent SDK for Python takes its settings from a `ClaudeAgentOptions` object, such as `options = ClaudeAgentOptions(system_prompt="You are a helpful assistant", max_turns=1)`, which is handed over as `query(prompt="Tell me a joke", options=options)`.

**Cause.** Claude Code, by default, builds the system prompt on the first request of a session and records it. Every later request reuses the recorded prompt, even after the session is resumed. New wording takes effect only once the session is compacted or a new session begins.

**Fix.** Start a new session, or have the prompt rebuilt on every request, which is useful while you iterate on wording. For the latter, set `snapshot` to `False` in the `{"type": "preset", ...}` or `{"type": "custom", ...}` dict:

```python
options = ClaudeAgentOptions(
    system_prompt={"type": "custom", "prompt": "You are a release bot.", "snapshot": False}
)
```

**Check the CLI version.** This requires Claude Code CLI 2.1.257 or later. The behavior also differed before 2.1.265: a session with an `append` or custom prompt recorded that prompt only when `snapshot` was True.

The CLI in use is, by default, the one bundled with the SDK package, which needs no separate installation. To run a specific version or a system-wide installation instead, install Claude Code with `curl -fsSL https://claude.ai/install.sh | bash`, or give a custom path through `ClaudeAgentOptions(cli_path="/path/to/claude")`.